**Anthropic's stated stance on good-faith security research**

Security researchers who identify and report potential vulnerabilities while acting in good faith are doing work that Anthropic says it appreciates. Anthropic pairs that acknowledgement with a claim about its priorities: it ranks the security of its systems and of user data as its top priority. The company sets out this position in SECURITY.md, the security policy for the GitHub repository anthropics/k12-teacher-skills, which contains the agent skills that come with Claude for Teachers.